# Troubleshooting: Claude Code metric totals that look wrong

These entries concern the OpenTelemetry metrics that Claude Code exports to your backend.

### Edits were blocked, but the rejection count barely moved

Check what blocked them. The metric `claude_code.code_edit_tool.decision` records permission decisions on Edit, Write and NotebookEdit. When a `Read` or `Edit` deny rule refuses an Edit or Write call, though, the counter is usually not incremented. A chart of `decision` equal to `"reject"` therefore understates refusals that come from those rules.

### There are more accepts than anyone remembers approving

The counter isn't limited to choices people make. Permission modes, rules and hooks also produce decisions that it counts. Group by `source`, which tells where each decision came from and takes one of six values: `"config"`, `"hook"`, `"user_permanent"`, `"user_temporary"`, `"user_abort"` and `"user_reject"`. Grouping by `tool_name` separates `"Edit"`, `"Write"` and `"NotebookEdit"`.

### Many edit decisions show the language `"unknown"`

The `language` attribute names the programming language of the edited file, such as `"Python"` or `"JavaScript"`. A file whose extension Claude Code doesn't recognize is reported as `"unknown"`.

### Input tokens seem far too low

On `claude_code.token.usage`, the `type` attribute has four values: `"input"`, `"output"`, `"cacheRead"` and `"cacheCreation"`. Tokens served from the prompt cache go to `"cacheRead"`, tokens written to it go to `"cacheCreation"`, and neither group is part of `"input"`. Include both cache series in the query.

### Cache writes can't be split by lifetime

That is expected for this attribute. `"cacheCreation"` is a combined figure for writes with the five-minute lifetime and writes with the one-hour lifetime.